**Q: I'm writing a typed wrapper. What comes back after approving a spend limit increase request in the Claude API?**

The beta endpoint `POST /v1/organizations/spend_limit_increase_requests/{spend_limit_increase_request_id}/approve` returns the request object, whose `type` is `"spend_limit_increase_request"`. Its other fields are:

- `id`, a string
- `actor`, who submitted the request
- `created_at`, a date-time
- `period`, one of `"daily"`, `"weekly"` or `"monthly"`
- `resolution`, how the request was resolved
- `resolved_at`, a date-time
- `resolved_by`, who approved or denied it
- `spend_limit`, a configured cap on metered spend
- `spend_summary`, a per-member row of the effective-limit report
- `status`, one of `"approved"`, `"denied"` or `"pending"`

Model `resolution`, `resolved_at`, `resolved_by`, `spend_limit` and `spend_summary` as nullable.